# Did I mix up two users' chats?

Developers who see a thinking block rejected as belonging to another conversation often start by auditing session handling or user routing. The rejection says nothing about either, since the Claude API compares neither sessions nor users here. What it detected is that the material preceding the block is no longer the same. The mechanism is the prefix check of preserved thinking, found on models including `claude-sonnet-5-6` and `claude-mythos-5-2`, and its 400 error reads "The block is bound to a different conversation" whenever that earlier content is what differs.